The product-management plugin in anthropics/knowledge-work-plugins defines ten connector categories: calendar, chat, competitive intelligence, design, email, knowledge base, meeting transcription, product analytics, project tracker and user feedback. Each category has a matching placeholder, written as two tildes plus the category name, such as `~~calendar` or `~~user feedback`. A placeholder stands for whatever tool the user connects in that category.